**How many `anthropic-beta` headers get read?**

`anthropic-beta` names the experimental features a request opts into, and the Claude API reads every copy of it. These three lines:

```http
anthropic-beta: feature1
anthropic-beta: feature2
anthropic-beta: feature3
```

are therefore equivalent to this one:

```http
anthropic-beta: feature1,feature2,feature3
```

The equivalence does not hold on Claude Models on Google Cloud (Google managed). That platform reads only one `anthropic-beta` header and ignores the rest, so betas listed in the other headers do not take effect.